**A folder named "test"**

The eval data for a Claude-powered job-posting classifier sits in two folders, `train` and `test`. Each week the developer keeps whichever prompt variant scores best on `test`, and now plans to put the latest `test` score in a launch report.

That number will flatter the result. In an eval-driven Claude cost search, any split whose score picks the winner each round is a selection set, whatever its label says. It has steered the choices, so it no longer works as a holdout, meaning data that played no part in choosing.

For the headline, the developer pre-registers confirm runs: the runs that will produce the reported figure are fixed in advance, and their result is the one published. Some shrinkage from train to holdout is expected, so a confirm score below the weekly scores is normal.